The reliable knowledge cutoff of a Claude model is the date through which its knowledge is most extensive and reliable. For Claude Haiku 4.5, that date is February 2025. The model also has a second, later date, its training data cutoff, which is July 2025. The two values are listed separately and should not be confused.